**When a host's saved conversation reaches the device and Amazon Bedrock**

A Claude Code conversation saved on a Linux or macOS SSH host travels in two steps. It lands in full in Claude Code's store on the user's device before any message is sent, together with its subagent files and all `agent-*.jsonl` files from that project folder, which go unchecked. It goes on to Amazon Bedrock, with its tool results, starting with the first message that the engine sends. The first step is triggered by picking a session after typing `/resume` in Claude Desktop (6.28899.6 or later, on Amazon Bedrock).